**A blocked site that still opens**

Noor, a paralegal, types a news site's address into the browser pane and the page opens, although IT said the site was blocked. Parts of it are missing, and Claude can't work with it for her.

This is how the built-in browser's site policy works in Claude Desktop on third-party (3P). The policy, set by admins with `builtinBrowserDefaultDomainPolicy` and its domain lists, restricts Claude and not the user. Noor can still type a blocked site's address and open the page. The pane then shows the banner "This site is blocked by your organization's policy", and Claude's tools stay off on that page.

The gaps have their own cause. Under the `block` value, where Claude can open only listed sites, frames on that page load only from the page's own site and from sites that the policy allows. Content framed from elsewhere doesn't appear.